**Which APIs do I use to call Claude on Amazon Bedrock's `bedrock-runtime` endpoint?**

*I've only used the Claude API directly so far. My team runs on AWS, and someone pointed me at `bedrock-runtime`. Is it the same thing with a different hostname?*

Not quite. Amazon Bedrock's `bedrock-runtime` endpoint serves Claude models through two APIs, `InvokeModel` and `Converse`, and it uses AWS event-stream encoding. A call to Claude through Bedrock therefore differs slightly from a call made directly to the Claude API, so expect small changes to your existing code. You have two ways to make the calls: one of Anthropic's client SDKs, which support Bedrock, or an AWS SDK such as `boto3` used directly.